**`installed_plugins.json` recovery in Claude Code 2.1.283**

`installed_plugins.json` is a Claude Code plugin file that gets rebuilt when it cannot be read at all. Version 2.1.283, released September 25, 2026, improved that recovery. Before the rebuild, the unreadable contents were kept in a file beside the original, and `claude plugin list` named that file so the user could find it.

```
claude plugin list
```